Two suppliers feed a restaurant group's purchasing agent on Claude Managed Agents, each through its own MCP server. Both issued the developer an OAuth client secret. The fishmonger's instructions say to present it with HTTP Basic auth, while the wine merchant wants it inside the request body.

Both apps are confidential OAuth clients, meaning clients that hold a secret. In a Managed Agents vault, which stores credentials on the developer's behalf, each supplier gets an `mcp_oauth` credential. The `token_endpoint_auth` field in its `refresh` block sets how `client_secret` travels to the token endpoint.

For the fishmonger, `client_secret_basic` uses HTTP Basic auth:

```json
"token_endpoint_auth": { "type": "client_secret_basic", "client_secret": "..." }
```

For the wine merchant, `client_secret_post` puts the secret in the body:

```json
"token_endpoint_auth": { "type": "client_secret_post", "client_secret": "..." }
```

The stored `client_secret` is write-only and never comes back in API responses.